**`invalid_grant` on refresh, Claude sign-in. Recoverable?**

Only through a new sign-in. For signing in with Claude (a Beta Service), `invalid_grant` on a refresh means that the refresh token has expired or is no longer valid, and your app must sign the person in again.

Expiry isn't the only way to get there. Each refresh replaces the token, and the old one stops working with no grace period. If you retry after receiving no response, a 429 or a 5xx, and the earlier request had completed, the retry returns `invalid_grant`. A newer sign-in by the same person can also end the earlier refresh token, when both sign-ins have `offline_access` and only sign-in scopes.